**Logging a call when no meeting notes exist**

A calendar event without a description leaves nothing to put in the body of a logged call. The call still gets written to HubSpot, with the stand-in text "Meeting held; notes to be added." stored in `hs_call_body`, the call activity's body property. The user is told that this text is only a placeholder, which lets them add real notes if they want those on the deal timeline. Anthropic demonstrates this handling in the log-call worked example of the crm-autopilot skill, part of its small-business plugin.